A coworking chain gives every building's front-desk agent its own bundle of door-system and printer logins. The operations dashboard needs two things: a button that starts a bundle for a newly opened building, and a table of the bundles that already exist.

In Claude Managed Agents (beta), such a bundle is a vault, a store of credentials that Anthropic manages. Both dashboard features use one path, `/v1/vaults`, and the HTTP method selects the operation:

```http
POST /v1/vaults
GET  /v1/vaults
```

`POST` is CreateVault and makes a new vault, so it sits behind the button. `GET` is ListVaults and fills the table. Neither URL contains a vault ID, since these calls address the collection. Both requests need `anthropic-beta: managed-agents-2026-04-01`, an `anthropic-version` header and an API key.